# Decision Guide: Single Buffer or Separate Planes in the Zoom Video SDK for Windows

Video data in the Zoom Video SDK for Windows can be handled as one buffer or as separate Y, U and V planes. The Windows API reference in the partner-built Zoom plugin (anthropics/knowledge-work-plugins) offers this choice in three places.

**Reading a frame.** A `YUVRawDataI420` object supports both styles. For the whole frame, call `GetBuffer()` and `GetBufferLen()`. For individual planes, call `GetYBuffer()`, `GetUBuffer()` and `GetVBuffer()`. An optional alpha channel comes from `GetAlphaBuffer()`.

**Sending video.** `IZoomVideoSDKVideoSender::sendVideoFrame` has a single-buffer overload and a three-plane overload. Both accept width, height, frameLength and rotation and return `ZoomVideoSDKErrors`, so the layout of the data can decide.

**Sending shared content.** An `IZoomVideoSDKShareSource` implementation receives its `IZoomVideoSDKShareSender*` in `onShareSendStarted`; its other callback is `onShareSendStopped()`. The two overloads here are not symmetric:

```cpp
virtual ZoomVideoSDKErrors sendShareFrame(char* frameBuffer,
                                         int width, int height,
                                         int frameLength) = 0;
virtual ZoomVideoSDKErrors sendShareFrame(char* yBuffer, char* uBuffer, char* vBuffer,
                                         int width, int height,
                                         int frameLength,
                                         int rotation) = 0;
```

If a shared frame needs a rotation value, the three-plane form is the one that accepts it. The single-buffer form has no such argument.

| Call | Rotation with one buffer | Rotation with Y, U, V |
|---|---|---|
| `sendVideoFrame` | Yes | Yes |
| `sendShareFrame` | No | Yes |

**Interpreting share codes.** The `ZoomVideoSDKErrors` enum defines five share values, each prefixed `ZoomVideoSDKErrors_`. Code 6001 is `Session_Share_Error`, 6002 is `Session_Share_Module_Not_Ready`, 6003 is `Session_Share_You_Are_Not_Sharing`, 6004 is `Session_Share_Type_Is_Not_Support`, and 6005 is `Session_Share_Internal_Error`.